**`*mcp.UnsupportedValueError` from `mcp.ToMessage` (Claude API, Go SDK v2)**

`*mcp.UnsupportedValueError` is the error that `mcp.ToMessage` returns in v2 of the Claude API Go SDK (API version `2026-10-21`) when the role it receives is neither `user` nor `assistant`. Those two roles are the ones that avoid this error. Version 1 of the SDK did not reject other roles. It copied whatever role was present into the resulting message.